**Q: We only care about Access Transparency settings on the EFS workspace, don't we? The non-EFS one is just ordinary traffic.**

The non-EFS workspace is where the setting can break things. Customers without Enterprise Frontier Safeguards (EFS) send requests under a user profile that you left unmarked, and an unmarked profile isn't approved. If Access Transparency is on for the workspace without EFS, or for your platform's whole organization, Anthropic can refuse those requests for that reason.

Check both levels, because an organization-wide setting counts too. If either is on, ask your Anthropic account team how to serve these customers, and do that before you send any of their requests.